A hospital network's IT lead, Priya, noticed that a data analyst who sits on both the research team and the reporting team kept starting new Claude chats on a different model than the reporting team's setting. Each team's group had a custom role with its own starting model.

This is how Claude Enterprise resolves overlapping custom role defaults. When a member belongs to several groups whose custom roles set different default models, the most capable one wins. Capability is judged first by model family (Haiku, Sonnet, Opus), with the more capable family taking precedence. Within one family, the newer release takes precedence. If the research role defaults to Claude Opus 4.7 and the reporting role to Claude Sonnet 4.6, the analyst starts on Claude Opus 4.7. Custom roles only affect members whose role is set to "Custom."